An automation developer parses Claude Code's output with a script, using `--output-format json`. A colleague tells her that their configuration triggers two warnings, yet she sees nothing on stderr.

In a background session, or with `--output-format json` or `stream-json`, Claude Code writes both of these warnings to the debug log instead of stderr:

- "has a wildcard before the rest of the command", for a `Bash` allow rule such as `Bash(git * main)` whose `*` also matches inserted options
- "Denying Bash also turns off the PowerShell tool", for Windows machines with Git Bash installed where the whole Bash tool was removed

To read them, she runs Claude Code with `--debug`, which captures the log at:

```text
~/.claude/debug/<session-id>.txt
```